**Q: I'm brand new to Claude Managed Agents. Someone told me the notebook about fixing failing tests is the place to start. Is that right?**

Yes. In the `managed_agents` directory of the anthropics/claude-cookbooks repository, `CMA_iterate_fix_failing_tests.ipynb` is the entry-point notebook. Claude Managed Agents is Anthropic's hosted runtime for stateful, tool-using agents, and this tutorial teaches it through one concrete job: taking a buggy package with a failing test suite and getting it to green with a do → observe → fix loop.

Along the way it introduces the three core objects (agent, environment and session), file mounts, and the streaming event loop. The guided tutorials have no strict reading order, but this one introduces every API shape that the others build on.